**Could someone give me the complete roster, betas included, for Claude's between-tool-call reasoning on Microsoft Foundry hosted on Azure? I keep finding the longer list for other platforms.**

Microsoft Foundry (hosted on Azure) lists eight models for interleaved thinking, all through the Messages API.

Available (seven):

* Claude Opus 5.5, Claude Opus 5 and Claude Opus 4.8
* Claude Sonnet 5.6, Claude Sonnet 5.5 and Claude Sonnet 5
* Claude Haiku 5.5

Beta (one):

* Claude Haiku 4.5, which interleaves only with the deprecated extended thinking and the `interleaved-thinking-2025-05-14` beta header

A longer list does exist for Microsoft Foundry (hosted on Anthropic) and Claude Models on Google Cloud (Google managed), with 17 Available models and two in beta. It doesn't describe the Azure-hosted option.